**Claude pulled all my company data. What happens next?**

You move to the Analyze phase, the middle step of Claude's three-phase financial analysis workflow (Retrieve, Analyze, Create). Here Claude processes and interprets the data that it retrieved from integrated sources such as Daloopa or S&P Global. It identifies trends, calculates metrics and generates insights.

The tools of this phase are calculations, comparisons and pattern recognition, which turn raw figures into something you can act on. For a single company, that could mean asking Claude to calculate the free cash flow conversion rate and compare margins to the prior year. The findings then feed the Create phase, where they are packaged into a deliverable.